The MCP Progressive Disclosure Working Group targets three problems caused by long flat lists of Model Context Protocol (MCP) primitives (Tools, Resources, Prompts, Tasks):

- **Context overload**: loaded into an LLM's context, a primitive list can overwhelm the model and lead to confusion and poor selection.
- **Inefficient operations**: long lists in the context consume many tokens, which increases processing cost and response latency.
- **Poor developer experience**: the lack of organizational tools makes primitives harder to manage and maintain.